`/v1/agents`, `/v1/sessions`, and `/v1/environments` are the endpoints to which the Claude Managed Agents (beta) data-handling terms apply. Under those terms, Managed Agents is not eligible for zero data retention (ZDR), except for self-hosted Managed Agents under Legacy ZDR. It is also not eligible for HIPAA, and that holds for all Managed Agents sub-features.